**Q: I want users to see text appearing live, but I also need a typed result at the end. I thought streaming and schemas didn't mix. Do I have to pick one in Ruby?**

They work together in the Anthropic Ruby SDK. Pass `output_config` to `messages.stream`, where `Output` is your `Anthropic::BaseModel` class describing the expected JSON shape:

```ruby
stream = anthropic.messages.stream(
  model: "claude-sonnet-5-6",
  max_tokens: 1024,
  messages: [{role: "user", content: "give me some famous numbers"}],
  output_config: {format: Output}
)

stream.text.each { |text| print(text) }

stream.accumulated_message.parsed_output
```

What `stream.text` yields along the way is raw text. The parsed object is available after the stream completes, and you read it from the accumulated message with `parsed_output`.